Who decides when a cheaper Claude model should ask a frontier model for help? Leaving it to the cheaper model calls for the very judgment that model lacks, so a cheap signal is needed to gate the call well. How often the call happens also shifts with effort: a lower setting can cut it from most tasks to almost none, leaving the pair scoring under the cheaper model by itself. That frequency is the consult rate, and along with a wide capability gap it determines whether the advisor pattern pays.